Before approving a change, an IT manager at an architecture firm asks a pointed question. His team wants conversation content from Claude Desktop on third-party (3P) to land in the firm's own monitoring system, and he wonders whether switching that on also sends a copy to Anthropic.

The feature in question is content capture, part of the app's OpenTelemetry export. Captured content is exported only to the `otlpEndpoint` that the firm configures, and Anthropic does not receive it through this export. Conversations still go to the inference endpoint, and that path depends on the provider. With Google Cloud's Agent Platform or Amazon Bedrock, the cloud provider governs data handling. With Microsoft Foundry, Anthropic operates the models as an independent processor for Microsoft. On the Claude API, Claude Platform on AWS, and Claude Models on Google Cloud (Anthropic managed), conversations are sent to Anthropic.